**Pull request feedback: a health script for a Claude Enterprise MCP tunnel on Docker Compose**

The proposed script, `tunnel-health.sh`, runs from the operator's home directory on the first host:

```bash
#!/bin/bash
# Tunnel is healthy if this date is in the future
sudo openssl x509 -in data/tls.crt -noout -enddate
```

**Comment 1: working directory.** The path `data/tls.crt` is relative. Docker Compose maintenance commands run in the install's deployment directory unless a step says otherwise, so change into it first.

**Comment 2: host coverage.** Run this on every host. The first host alone renews the server certificate, following the daily schedule from setup, and added hosts keep their old file until each new certificate is copied to them.

**Comment 3: the comment line overstates the check.** The tunnel stack has three expiring credentials: the connect token, the server certificate and the certificate authority (CA). Expiry of any one makes requests through the tunnel fail. This script sees only the certificate, so the token and the CA need reminders of their own.

**Comment 4: no restart step.** The description suggests restarting the proxy on the first host after renewal. That isn't needed. When 30 days or less remain, the daily renewal signs a new certificate with the install's CA, and it uses no token, no API call and no restart of that install's proxy.

**Comment 5: the CA gap.** Renewal doesn't check the CA's expiry date. Add a note telling operators to read it on the tunnel's page in claude.ai.

Suggested version:

```bash
#!/bin/bash
# Server certificate only. Run on each host; pass the deployment directory.
cd "$1" || exit 1
sudo openssl x509 -in data/tls.crt -noout -enddate
```